**Don't count every result on the stream as an echo**

Suppose a client marks a job as delivered whenever a custom tool result shows up on the event stream, on the theory that the event echoes its own request. With async tools enabled in Claude Managed Agents (beta), that theory fails. When the server closes a call, it records a result itself, and the agent's scripts, which make the tool calls, are able to send one as well. Each of these appears as the same event type, `user.custom_tool_result`.